No restart is required after switching a hookify rule on or off. The next tool use already reflects the new state, whether the rule's frontmatter went from `enabled: true` to `enabled: false` or the other way. This behavior is listed among the important notes of the configure command, which Anthropic's hookify plugin provides for enabling and disabling rules interactively.